Elif, a technical lead, is coaching a junior colleague whose patch to the Anthropic SDK for Python alters a header sent to the server and makes Python act differently from the libraries for other languages. Neither point appears in his write-up, and she wants to tell him exactly what to flag.

The CLAUDE.md contributor guide in `anthropics/anthropic-sdk-python` lists three things a pull request should call out:

- behaviour changes,
- wire-level changes, meaning changes to what travels over HTTP, such as requests and headers,
- cross-SDK divergence, meaning places where this SDK differs from the other SDKs.

The altered header is a wire-level change and the mismatch is a divergence, so he states both explicitly. Elif adds that the guide also expects behaviour changes to be ported to the other SDKs, with the sibling pull requests linked.